**Settings that run commands or redirect traffic**

A configuration value that names a local command, points to a credential file, moves sign-in elsewhere, or sends requests to another destination gets special handling in Claude Desktop when a bootstrap server delivers it. On a device that read `bootstrapUrl` (the address of that server) from a local file or user-scope registry policy, the app by default waits for the user's approval before applying it. These are the keys that require user consent. The group includes the inference base URL keys, the AWS profile keys, `inferenceVertexCredentialsFile`, `inferenceCredentialHelper` with its related keys, and marketplace or connector entries naming a helper or local command.